**Worked example: answering a colleague's question about AI fluency**

A team lead hears about the Anthropic Education Report: The AI Fluency Index and asks a colleague two things. Which behaviors does the report count as AI fluency, and is there anything practical the team could do with them?

The colleague answers both questions with one recommendation: the Claude Academy tutorial that covers the behavioral indicators of the 4 Ds of AI fluency.

On the first question, she explains that the tutorial lists, in full, the AI fluency behaviors that the report cites. The team lead does not have to assemble the list himself, because Claude Academy already provides it.

On the second question, she points out that the tutorial goes beyond naming the behaviors. It is written as a quick reference, it shows what each behavior looks like, and it sets specific tactics next to the behaviors for people to try during their everyday work.

The team lead opens the tutorial, reads through the list, and chooses one behavior. He reads what that behavior looks like, then picks a tactic to try during his ordinary tasks that week. When a teammate later asks where the behaviors came from, he names the Anthropic Education Report: The AI Fluency Index and sends the teammate to the same Claude Academy tutorial.